Credentials for Model Context Protocol (MCP) servers stay out of the agent definition in Claude Managed Agents (beta), where each server is declared by name and URL with no token. A credential has the type `mcp_oauth` or `static_bearer`, and it belongs to a collection that is registered once. Sessions then point at that collection by its ID when they are created. Such a collection is called a vault.